The Pathfinders are Carvana's internal testing group. According to Anthropic's case study of the online car retailer, they had been testing Claude models since Sonnet 3.5, using them for coding and other complex, multi-step work. At the time of the case study, Claude Tag defaulted to Opus 5, a model Carvana found very well-suited to the range of tasks run through Tag. Across the company, teams used Opus, Sonnet, and Haiku according to the needs of each workflow.